**I've used `lifecycle { prevent_destroy = true }` for years. Is the Anthropic provider's `deletion_protection` the same thing, where removing the block gets around it?**

They differ on exactly that point. The Anthropic Terraform provider reads `deletion_protection` from state, so the protection outlives the configuration: delete the resource block and it still holds, unlike `lifecycle { prevent_destroy = true }`. The plan fails and nothing is destroyed.

Reading from state has a second consequence. A single apply can't both switch protection off and destroy the resource. Turning it off needs an apply of its own, and the destruction comes afterward, once state records that protection is off.